**Where retry and timeout settings go when building a PHP client for Claude**

Developers who try to tune retries or timeouts while constructing `Anthropic\Client` will find no dedicated arguments for them. Writing `timeout:` or `maxRetries:` directly in `new Client()` doesn't match the Claude API PHP SDK's constructor. Each of the two is an entry in an options array, and that array is passed as `requestOptions:`. Leaving out the retry entry gives two retries. The `'timeout'` entry has no effect by itself, because the SDK doesn't enforce it.

```php
use Anthropic\Client;

$client = new Client(requestOptions: ['maxRetries' => 4]);
```